# Worked example: resuming after the worktree directory was removed

Dana starts Claude Code in a git worktree, a separate working directory on its own branch:

```bash
claude --worktree feature-auth
```

By default this creates `.claude/worktrees/feature-auth/` at the repository root. Later that directory is removed, and Dana resumes the conversation interactively from the main checkout.

**What she sees.** Claude Code can't return the session to its worktree, so it tells her. Such messages open with one of four phrases: `Your worktree <path> no longer exists`, `Could not verify your worktree <path> this time`, `Did not re-enter your worktree <path>`, or `Could not re-enter your worktree <path>`. Hers is the first, which is the one for a removed directory.

**What Claude Code does.** The session continues in the current directory without isolation. Claude Code also clears the worktree binding, the session's tie to that directory, and records the clear in the session transcript. Dana has nothing to repair.

**Variation 1: transcript writes are suppressed.** The message changes. It says the binding could not be cleared and that Claude Code will re-check the worktree on a later resume.

**Variation 2: a script does the resume.** In a non-interactive `claude -p` run or through the Agent SDK, the wording differs but the outcome matches the interactive one. Claude Code prints this on stderr and continues the session without isolation:

```text
Notice: the worktree <path> for this session no longer exists...
```

The notice for a removed worktree can also read `was partly removed...`, and the session continues in that case too.